**Validating user-supplied files in an MCP host**

File content that a user supplies passes through the host before reaching a Model Context Protocol (MCP) server, which raises the question of what validation the host must perform. The draft proposal SEP-2356 points to OWASP ASVS V5 as its reference on general upload hygiene. The host-side validation requirements themselves are a topic on which the MCP File Uploads Working Group coordinates with the Security Interest Group.